**What Claude in Amazon Bedrock is**

Claude in Amazon Bedrock is the way to call Claude through the Messages API on Amazon Bedrock's `bedrock-mantle` endpoint. Requests go to the path `/anthropic/v1/messages` and have the same shape as Messages API requests sent to the Claude API. Authentication, billing and security boundaries are AWS-native.

AWS manages the infrastructure behind the endpoint. The arrangement is called zero operator access, which means that nobody at Anthropic has access to the inference infrastructure. A developer can therefore build a sensitive application that stays entirely inside the AWS security boundary.

Two neighboring offerings have similar names. Claude on Amazon Bedrock (note "on", not "in") covers the `InvokeModel` and `Converse` APIs, which live on a different endpoint, `bedrock-runtime`. Claude Platform on AWS is the alternative that Anthropic operates on AWS, and it is billed through AWS Marketplace.

| Offering | Distinguishing feature |
| --- | --- |
| Claude in Amazon Bedrock | Messages API on `bedrock-mantle`, AWS-managed infrastructure |
| Claude on Amazon Bedrock | `InvokeModel` and `Converse` on `bedrock-runtime` |
| Claude Platform on AWS | Operated by Anthropic, AWS Marketplace billing |

The endpoint name also appears in the IAM permissions for Claude in Amazon Bedrock. An IAM role that developers assume to call it, for example, is granted `bedrock-mantle:CreateInference` on the ARNs of the models it may use.